A developer who helps run several open-source communities was comparing their conduct rules and noticed that one document read like others she had seen. She wanted to know where its text came from and which edition it followed, so that she could record it in her comparison. The document was CODE_OF_CONDUCT.md in anthropics/claude-for-legal, Anthropic's GitHub repository of reference agents, skills and data connectors for legal workflows. Its final part, headed Attribution, states: "This Code of Conduct is adapted from the Contributor Covenant, version 2.1." Her entry should list the Contributor Covenant as the origin and 2.1 as the version. Because the file describes itself as adapted, the wording to check for this project's rules on scope, reporting and enforcement is the wording in the repository's own file.